**Stopping the agent when your own check breaks**

Ingrid operates a deployment agent built on the TypeScript Agent SDK. A callback of hers asks a release calendar whether changes are allowed today. If that callback itself fails, she wants the agent's action stopped.

Her callback is a hook, a function tied to an agent event, and hooks are configured with a `HookCallbackMatcher` object. Its optional `onFailure` field accepts two values, `"continue"` and `"block"`. The value `"block"` blocks the action when a callback fails, so it is the one she needs:

```typescript
const releaseCheck: HookCallbackMatcher = {
  hooks: [checkReleaseCalendar],
  onFailure: "block",
};
```

In this example, `checkReleaseCalendar` is her own function of type `HookCallback`. The field belongs to the matcher, next to the required `hooks` array and the optional `matcher` and `timeout` fields.